# Postmortem: The Rollout Script That Interrupted Work and Still Got a 400

**Summary.** A script meant to change the tool list on several Claude Managed Agents sessions (beta, header `managed-agents-2026-04-01`) cancelled useful work in one session and looped on errors in another.

**How the script reasoned.** It sorted sessions by their four possible statuses. It skipped `terminated` sessions, which have ended, and left `rescheduling` ones alone while the platform retried a transient error automatically. It updated `idle` sessions at once. For `running` sessions it sent a lone `user.interrupt` event, waited for `idle`, and then updated, which is the correct sequence because the agent configuration changes only on an `idle` session.

**Failure 1: lost async work.** One session used async tools and showed `running` although the agent was only waiting. The interrupt ended the work that the agent was waiting for.

**Failure 2: repeated 400 errors.** Another session showed `idle`, and the script read that as "finished". The status means only that the agent is waiting for input, such as a user message or a tool confirmation; even a new session created without `initial_events` starts there. This session had a paused workflow run. Any open run, paused or running, makes the update return 400. The script's fallback was to interrupt and retry, but an interrupt does not end a run, so each retry failed identically.

**Fixes.**
- Before interrupting a session with async tools, decide whether the pending work can be sacrificed.
- When a workflow run is open, send a `user.message` asking the agent to stop its runs, or hold the update until all runs have ended.
- Stop treating `idle` as proof of completion.